What a Plugin version contains and who created it both appear in the example response of Get Plugin Version, the Claude API endpoint `GET /v1/organizations/plugins/{plugin_id}/versions/{version}` for Claude Enterprise organizations. The contents there are one entry with `type` `"skill"`, `name` `"review-pr"` and a `description`, held in an array called `components`. The creator there has `type` `"user_actor"`, a `user_id` and the `email_address` `"user@example.com"`, held in an object called `created_by`.